# Questions about eval reports on a Python-only machine

These answers apply to the build-eval workflow of the claude-api skill (`/claude-api build-eval`), which measures whether a Claude-powered app works.

**What does the user normally receive after a run?**
The user receives `report.html`, generated by one of the skill's two report builders: the full viewer (`build-report.mjs`) or the lite builder (`build-report-lite.mjs`). Raw JSON is never what the user is shown, and a hand-written HTML index is not a substitute.

**The builders run with `node` or `bun`. What if neither is installed?**
The deliverable becomes a markdown table computed from `results.jsonl`, the file of result rows that the runner writes. The table lists the case, its split, and each variant's mean of the primary metric over the repetitions whose status is ok. These are the numbers that `trajectory/scores.tsv` would otherwise hold. The trace file paths accompany the table.

**Is it acceptable to write a small HTML page by hand in that situation?**
No. The rule against hand-rolled HTML still holds when the builders cannot run.

**Our runner emits results in its own shape. Where are the expected fields defined?**
The field reference is `shared/evals/report/SCHEMA.md`, which ships in the skill. A custom adapter for differently shaped results is a full-viewer feature, so it is not an option with the lite builder.

**The user wants a chart that the deliverable lacks. What now?**
Build it as an additional page that sits beside the deliverable and never replaces it, following the "Pages beyond `report.html`" part of that same schema reference. With the lite report, typical requests are a chart, the diff on the page, or a dashboard. Build such a page when the user asks for it, and do not offer one unprompted.